To supply an AI workflow in Claude with market prices, news, company fundamentals or global macroeconomic data, one option in the Claude marketplace comes from a financial data marketplace that passes this information on directly from its provider partners. The marketplace is called viaNexus, and its listing, which can be added to Claude, is named viaNexus vAST.